Aboard a research vessel, the satellite link fades while a Python maintenance assistant on `claude-haiku-4-5-20251001` is streaming pump-repair steps. The engineer waits for an automatic second attempt, and none comes.

The SDK thread helper for message threads (beta, header `message-threads-2026-08-12`) doesn't retry a dropped stream. It keeps the finished blocks plus whatever text arrived. The next turn then goes out as a new create request with the full conversation, in place of a continue request with only new messages.

To resend the interrupted turn instead, the app calls the send method with nothing in it:

```python
thread.send()
```

Go and C# use `Send()`, and Ruby uses `send_message()`. One exception applies to requests with a strict tool or a JSON output format: after a drop, don't run the response's tool calls, and start a new thread that leaves the response out.